Cost per passed attempt expresses a configuration's spend relative to the attempts that succeeded. On Anthropic's internal coding benchmark on Claude Managed Agents, it was $6.63 USD for Claude Opus 5.5 alone at `medium` effort. With Claude Haiku 5.5 subagents under Claude Opus 5.5 it was $4.86 USD with no added prompt and $4.81 USD with a delegation system prompt. Claude Opus 5.5 alone at `low` effort had the lowest figure of the four, $2.92 USD.